Listing Zoom Contact Center recordings by queue or by user is associated with two classic Zoom OAuth scopes, but the List recordings and List engagement recordings APIs appear under just one of the pair. According to the Zoom plugin's `classic-scopes.md` reference (anthropics/knowledge-work-plugins), that broader scope, for viewing all contact center recording information, is `contact_center_recording:read:admin`. The narrower one, for viewing your own contact center recording information, is limited to List queue recordings and List a user's recordings and is named `contact_center_recording:read`.